**Q: We've got a new build going out soon and I always scramble on the store text and images. Does the AppScreens plugin for Claude help with that side of a launch?**

It does, through a skill called app-release-prep. That skill prepares an App Store or Google Play release around the build. It writes a release brief, writes the listing copy, and plans which screenshot changes the release needs. Some of its abilities carry a condition: with AppScreens connected, app-release-prep can also preview listing text and apply it. The plugin's Claude marketplace listing attaches that connection condition to previewing and applying text, and it describes the brief, the copy and the screenshot plan without it.